**Q: I found a cute domain with "claude" in it for my product. Any problem using it as the homepage of my Sign in with Claude app?**

Yes. For a live OAuth app in the Sign in with Claude beta, a homepage hostname that contains `claude` or `anthropic` limits sign-in to test users. Imitations of either word count too, so a lookalike spelling doesn't get around it.

Pick a hostname that's free of both words and on a domain of your own, and choose it before you publish in the Claude Console. Replacing it later has a cost: any change to a live app's homepage hostname also restricts sign-in to test users until Anthropic approves it.